**Q: Does the C++/CLI wrapper material in the Zoom plugin only apply to Zoom's own SDK?**

It applies more widely. The Zoom plugin's video-sdk/windows skill includes an 8-pattern C++/CLI wrapper guide meant for wrapping any native C++ library for use from .NET. Pattern 1 deals with basic wrapper structure, covering project setup and class layout. Pattern 3 uses gcroot for native-to-managed callbacks, so events raised in native code reach managed code. Pattern 4 handles cleanup by pairing a destructor with a finalizer for IDisposable, written in the skill as `~Class()` and `!Class()`. The guide lives in `examples/dotnet-winforms/README.md`, which also has a Common Errors part for troubleshooting wrappers.